**Exact tool names for each read**

Because a read calls only the tools named to it, under exactly those names, a guessed prefix or a shortened list is not acceptable when dispatching one. Claude is told to pass every tool name it found for the system as written, along with the household identity, the single system to query, the field schema and, for time-bounded reads, the window. Wealth.com serves both the estate-plan and tax look-back reads, so both receive its full tool list. These rules govern `claude-for-financial-advisors:source-extract` subagents in estate-and-tax-brief, from Anthropic's Claude for Financial Advisors plugin.